**One request, whole deck, first slide to last**

To get a text version of a presentation from the Claude API, the Claude Cookbook's Python sample for `claude-sonnet-5-5` puts the full PDF and a single prompt into one user message and asks for the complete response in a single message. In the code, `base64_string` is the base64-encoded deck and `prompt` holds the instructions. The recipe's prose describes the idea another way, as giving Claude the current slide together with its prior narration. Either way the deck is covered in order, and this recommended technique is sequential narration.

```python
messages = [
    {
        "role": "user",
        "content": [
            {
                "type": "document",
                "source": {
                    "type": "base64",
                    "media_type": "application/pdf",
                    "data": base64_string,
                },
            },
            {"type": "text", "text": prompt},
        ],
    }
]
```